**One customer submitted a book-length transcript and our Claude API spend jumped. Which lever covers that?** *We accept free-form text through a web form, with no size check anywhere.*

Token counting, used as an ingestion gate. That means counting the tokens in a submission at the point where it enters your system and deciding from that number whether it goes on to the model.

This is the cost lever that matches applications where users can submit input of unbounded size. The related input levers target different cost sources: prompt caching handles a repeated system prompt and tools, and tool search handles heavy tool schemas. For text whose length your users control, the gate belongs in front of the request.